**Raising a conduct problem in the MCP community**

Someone who sees behavior that breaks the community rules of the Model Context Protocol (MCP) project should take it to a Community Moderator first. If the matter has to go further, a Core Maintainer is the next step. The project sets the response time as immediate and does not count it in business days. This is the escalation path for the issue type called a Code of Conduct violation.